# Listing uses of a magic link as an SSO second factor

When a magic link is used as the second factor for single sign-on (SSO), the event appears in the Compliance API activity feed under the type `sso_second_factor_magic_link`. To list only those events for the authenticated tenant, pass the type in the `activity_types[]` filter:

```
GET /v1/compliance/activities?activity_types[]=sso_second_factor_magic_link
```

This filter cannot be combined with `exclude_activity_types[]`. Results are paginated, so keep requesting pages until `has_more` is `false`.